Queue slots keep running out at an ad-copy service. Its Python backend gives the agent a goal, then frees the slot only when the review of the draft passes. Jobs that finish any other way hold their slot forever.

The goal is a Claude Managed Agents (beta) outcome, and each evaluation cycle closes with a `span.outcome_evaluation_end` event. Passing is just one of four terminal results: `satisfied`, `max_iterations_reached`, `failed` and `interrupted`. The slot should be released on any of them. The fifth result, `needs_revision`, is different, because it means that another evaluation cycle follows, so the slot stays occupied.

```python
TERMINAL_RESULTS = {"satisfied", "max_iterations_reached", "failed", "interrupted"}

def should_free_slot(result: str) -> bool:
    return result in TERMINAL_RESULTS  # False for "needs_revision"
```